Cortex Analyst from Snowflake offers cross-region inference, which enables global deployment and access. Anthropic's customer case study on Snowflake lists this among the product's capabilities and adds a claim about speed: it enables deployment of sophisticated AI applications in days instead of months. Claude is the model Snowflake integrated into Cortex Analyst after evaluating multiple AI models.